**Q: MCP roots: what's the actual sequence of tool calls when Claude has to find a file?**

Roots in the Model Context Protocol (MCP) are the local files and folders that a server is granted access to. Claude Academy's video conversion example runs in four steps:

1. The user asks to convert a video file.
2. Claude calls `list_roots` to see which directories it can access.
3. Claude calls `read_dir` on those accessible directories to find the file.
4. Once the file is found, Claude calls the conversion tool with the full path.

The lookup happens automatically, so the user's request can be as short as "convert biking.mp4", with no path included.